**When the token also sits in a screenshot or a PDF**

Felix already masks a deploy token in the text that Claude's scripts return. Then he remembers that the same token appears in a screenshot and a PDF runbook in the repository, and at the bottom of a very long log.

His mask is a `PostToolUse` hook on `REPL`, the tool that runs JavaScript in Claude Code's experimental Code Mode. It returns a changed copy of `tool_response` as `updatedToolOutput`. To hide images, PDFs, or page errors, Felix sets `images`, `documents`, or `imagePagesFailed` to `[]` in the copy, and returns the copy each time the hook runs. The `imagePagesFailed` field lists the file path and error for each PDF page that couldn't be shown.

The long log needs one more step. On v2.1.331 or later, he omits `uncutOutputNote` from the copy, because that field gives Claude a path to the uncut text.